# Troubleshooting entry: a `.ps1` status line ends with a nonzero exit code on Windows

**Applies to:** Claude Desktop on third-party (3P) on Windows, with the `sessionStatusLine` key pointing at a `.ps1` script. The status line is the one line of organization text that the script prints above the message box.

**Symptom:** The line is missing, and `main.log` on the user's device has a `sessionStatusLine` entry containing `ended with exit code`.

**Cause:** Only exit code 0 lets the line show. A script that writes correct text and then exits with another code still has its line hidden. Code 1 is what a `.ps1` script ends with when an execution policy blocks it.

**Diagnosis:** To read the script's own error messages, open a new PowerShell window and paste these lines. They set Claude Desktop's working directory, `PATH` and module path, then start the script with the app's options and a test input:

```powershell
Set-Location "$env:SystemRoot\System32"
$env:PATH = "$env:SystemRoot\System32;$env:SystemRoot;$env:SystemRoot\System32\WindowsPowerShell\v1.0"
$env:PSModulePath = "$env:SystemRoot\System32\WindowsPowerShell\v1.0\Modules;$env:SystemRoot\System32\WindowsPowerShell\v1.0\Modules"
'{"session_id":"test","cost":{"total_cost_usd":1.24}}' | powershell.exe -NoProfile -NonInteractive -ExecutionPolicy Bypass -File "C:\Program Files\Example\status-line.ps1"
"exit code: $LASTEXITCODE"
```

**Resolution:** Where Group Policy permits only signed scripts, sign the script with a certificate that each device trusts and add it to each device's Trusted Publishers store. Where Group Policy turns scripts off, switch to a `.cmd` or `.exe` file. For an error inside the script, correct what the test run reports.

**Verification:** Restart Claude Desktop after each fix before reading `main.log` again. Repeated failures of one kind aren't all logged, so without a restart the absence of a new entry can mislead you.